**MCP skills: supported cloud providers and requirements**

MCP skills, which Model Context Protocol (MCP) servers provide to Claude Code, are supported on five cloud providers: Amazon Bedrock, Claude Platform on AWS, Google Cloud's Agent Platform, Claude Models on Google Cloud (Anthropic managed), and Microsoft Foundry. Developers need Claude Code v2.1.347 or later, a supported session type, and a supported model: a Fable model, or Claude Opus 4.8, Sonnet 5, Haiku 5.5, or later. An administrator must also turn the skills on.